# Worked example: moving one end customer to ZDR on the Claude API

A software company has accepted the Platform Zero Data Retention terms and created two workspaces, one for customers (end customers) eligible for zero data retention (ZDR) and one for the rest. One end customer matched eligibility list version `elst_011CZkZEw1jJdr7oATSiWoB2`, and the company recorded the result.

**Retention settings.** An organization admin opens the Data retention page in the Claude Console (platform.claude.com/data-controls/retention) and selects each workspace in the dropdown menu, if one appears. The ineligible group's workspace has standard (30-day) retention and the eligible group's doesn't, which is correct. This takes a direct look, because a wrong setting produces no error.

**Test request.** A developer sends one request through the eligible workspace to a model that the terms cover and gets a `404`. Until access is on, the result is that status or the model-specific data retention `400` error. The developer leaves 30-day retention off in that workspace; an error that continued would go to the account team. A later attempt succeeds.

**The mark.** With access on, marking comes before the traffic move. In the Python SDK (beta):

```python
import anthropic

client = anthropic.Anthropic()

profile = client.beta.user_profiles.update(
    "uprof_011CZkZCu8hGbp5mYRQgUmz9",
    policy_attestations={
        "efs_edc_20261119": {
            "type": "list",
            "eligibility_list_id": "elst_011CZkZEw1jJdr7oATSiWoB2",
        },
    },
    betas=["platform-efs-attestation-2026-11-05"],
)

print(profile.policy_attestations)
```

The printed value contains the mark. From here, each request for this end customer includes the user profile's ID. The profile serves this end customer alone, since the mark extends to nobody else.

**The move and the announcement.** The company routes the end customer's requests to the ZDR workspace. Access is on, eligibility is recorded, the profile is marked and the traffic has moved, so the company can now tell the end customer that ZDR applies.